To deal early with governance questions, such as who controls the available skills and how AI-generated code is reviewed, a large organization can begin narrowly and widen the rollout as its confidence grows. Beginning narrowly means limiting who has access at first, requiring code review processes, and defining which skills (packaged instructions for particular task types) are approved. This is the approach Anthropic suggested for Claude Code deployments in its May 14, 2026 article on large codebases.